**Q: I sent a date range to the Claude per-user token report, but the rows come back with empty start and end times. How do I get timestamps on them?**

Set `bucket_width` to `1d`, `1h` or `1m`. In the legacy `GET /v1/organizations/analytics/user_usage_report` endpoint, a row's `starting_at` and `ending_at` are null unless `bucket_width` is set. With it, they are RFC 3339 timestamps marking the row's UTC time bucket: `starting_at` is inclusive, and `ending_at` is exclusive and equals `starting_at` plus one `bucket_width`. The request must then include an `ending_at` parameter, and `1m` limits the range to 24 hours.

Without `bucket_width`, each row aggregates the requested range, with `starting_at` and `ending_at` each rounded down to the hour. The endpoint needs a Claude Enterprise plan and the `read:analytics` scope.